When reviewing Claude Haiku 4.5 code for a move to Claude Haiku 5.5, look for places where the model's behavior was tuned through request settings instead of instructions. On Claude Haiku 5.5, that guidance goes into the prompt. The settings to strip from each Messages API request are the sampling parameters, and there are three of them: `temperature`, `top_p` and `top_k`.